A colleague forwards a plant dashboard to a supply chain director, who wants to know which tool made it and how many days of history have piled up behind it.

The bottom of the page tells her both. The footer of the Operations Command Center, produced by the morning-plant-pulse skill in Anthropic's Claude for Manufacturing plugin, reads:

```
Generated by morning-plant-pulse — Manufacturing · <N> production days stored
```

The line names the skill that generated the page, and `<N>` is the number of production days stored. That count is printed from the `query`. It also sits in the figures block along with the rest of the page's numbers, so it can be checked there like any other figure.